For a batch of sympathy-card verses, the owner of a greeting-card shop asks the developer to let the agent "keep going, fifty rounds if it has to". The developer never set any such number and wants to know what applies now and how high it can go.

The setting in Claude Managed Agents (beta) is `max_iterations` on the `user.define_outcome` event, the event that gives a session a task `description` and a required `rubric`. When the field is left out, the default is 3, which is what the shop has been getting. The maximum is 20, so fifty is out of range. The most the owner can have looks like this:

```json
{
  "type": "user.define_outcome",
  "description": "Write ten sympathy-card verses",
  "rubric": { "type": "text", "content": "Four lines each, warm, no clichés." },
  "max_iterations": 20
}
```